`label_transfer.md` is a reference file in the scvi-tools skill of Anthropic's bio-research plugin, kept in the GitHub repository anthropics/knowledge-work-plugins. It covers label transfer with scANVI, meaning the use of a model trained on annotated reference data to predict cell types in new, unannotated query data. The file includes a troubleshooting table that lists an issue, a cause and a solution in each row. Its four issues are many low-confidence predictions, wrong predictions, gene mismatch, and every cell receiving the same prediction.